**We have twelve sessions on a paused agent. Will they all spring back to life together when I unpause? (self-hosted Claude Managed Agents)**

The agent's own sessions generally won't. Each one waits for a message, or for the answer to a call that is still open. Open calls are possible because custom tool calls and calls awaiting approval can stay open even at `paused`.

Two things break that quiet. If one of a session's workflow runs ends, that session stops waiting, and the agent can start a turn with no message. And if a coordinator uses this agent as a subagent, the coordinator's session doesn't have to wait for you: it can run the agent's work at once.